**Native Windows and other people's GitHub pull requests**

A GitHub pull request that another person opened can't get ongoing follow-up from Claude in Claude Code. Neither can a session on native Windows that lacks Git for Windows, or one on native Windows that runs a Claude Code version before v2.1.339. The follow-up that's unavailable is called a watch, the work on a pull request that `/steward` starts or that comes after a `/ship` review. The review itself remains available: in each of these cases, `/ship` is still able to review the change.